To find out which organization a particular email address would end up in, a Claude for Government tenant administrator can use a preview tool built for that test. It sits in the same place as the routing rules that are based on directory groups, meaning groups the identity provider has pushed over SCIM. Both the group-matching rules and the preview tool are on the full **Identity and access** page.